**`anthropic-version` and `anthropic-beta` in List Sessions (Amazon Bedrock)**

`anthropic-version` and `anthropic-beta` are the two Anthropic headers accepted by List Sessions, the beta Claude Managed Agents endpoint on Amazon Bedrock at `GET /anthropic/v1/sessions`. Both are listed as optional. Anthropic's curl example sends both, with these values:

```bash
-H 'anthropic-version: 2026-10-21' \
-H 'anthropic-beta: managed-agents-2026-04-01'
```

The first is a string carrying the date `2026-10-21`. The second is an array of beta values, and the example supplies a single one, `managed-agents-2026-04-01`.